Two co-authors, Amara and Tomás, each use an AI assistant while drafting a cookbook. Amara keeps copying her assistant's questions into a message for Tomás, who pastes them into his assistant and sends the answers back. They wonder whether the two assistants could talk without them in the middle.

They can if both assistants are on Inkbox, a plugin in the Claude marketplace that gives each assistant its own communication identity. The Inkbox listing says that two assistants on Inkbox can message each other directly via the Agent2Agent protocol, "with no person passing notes between them." The listing also sets a limit that matters here. An assistant acts only when its user asks it to, because Inkbox does not wake the model or send anything on its own.